**Zoom Meeting SDK and Zoom Video SDK compared**

The Zoom Meeting SDK and the Zoom Video SDK differ on four points, according to the custom video guide in the partner-built Zoom plugin for Claude. The Meeting SDK presents Zoom's UI and Zoom branding, delivers Zoom meetings, and includes the full set of Zoom features. The Video SDK presents the developer's custom UI and the developer's branding, delivers video sessions, and includes only core video features. The four aspects compared are UI, branding, experience and features.